Moving a workload from one-at-a-time requests to batch processing on Claude Platform on AWS also means checking its IAM policy. Synchronous calls to `POST /v1/messages` run under `CreateInference`, and that action does not extend to `POST /v1/messages/batches`. Submitting the batch takes `CreateBatchInference`. If the same workload counts tokens first with `POST /v1/messages/count_tokens`, the policy needs a third entry, `aws-external-anthropic:CountTokens`.